`user.message` and `user.define_outcome` act as the reset points for completion checks after you interrupt a Claude Managed Agents (beta) session that uses workflow runs (executions of agent-written programs that run many agents). Normally the work is done once every run has ended and a `session.status_idle` with `end_turn` follows. An interrupt narrows which idles qualify. Until you send one of these two events, leave idle events out of the decision, and count only an idle that arrives after the next one you send.